**The Stop button in the Chat SDK × Claude Managed Agents quickstart**

The Stop button in this browser research analyst (`managed-agents/chat-sdk` in `anthropics/claude-quickstarts`) takes the place of Send while a turn is running. Pressing it aborts the browser's request and nothing more. The bridge, the server code that connects Vercel's Chat SDK to the Managed Agents session, does not watch that abort signal, so the research turn carries on server-side. A message sent immediately afterwards waits in a server-side queue behind the unfinished turn. A long wait for the next answer is therefore expected and should not be read as a hang.